# Decision guide: interpreting a row from `anthropic_beta_rbac_role_permissions`

The Anthropic Terraform provider's `anthropic_beta_rbac_role_permissions` data source returns a role's permissions in the read-only list `items`. Each item has a `resource`, the thing the permission applies to, and an `action`, a String naming what is granted on it. The questions below turn one item into a plain statement of access.

**What kind of resource is it?** Begin here, because the vocabulary of `action` follows the resource. `resource` is documented as a tagged union whose `type` names the kind and determines the identifier fields present. Its nested attributes are `organization`, `connector`, `all_connectors`, `connector_tool` and `connector_scope`.

**Is it an `organization` grant?** Sort the action into one of three groups. A value matching `permission_*` is an admin-panel permission entitlement. `capability_access_all` and `capability_access_all_ga` are blanket capability-access modes. The remaining group is the product-feature entitlements, of which `chat` is an example.

**Is it a `connector` or `all_connectors` grant?** Three readings are possible:

- `use` or `always_allow` is a tool-access action.
- `grant` is the scope action.
- `interactive` or `managed` is an authentication-method action.

**Is it a `connector_tool` grant with an unfamiliar name?** Check whether `tool_name` looks like `{prefix}_{32-hex}`. The field carries the tool's published name, except that the server encodes any name that uses characters outside `[a-zA-Z0-9_-]` or collides with a reserved form. The encoded value joins a shortened readable prefix to a hash and is stable, but decoding it back to the published name is not possible.